Reading files and swapping lines both work in an aquarium monitoring project, yet asking Claude for a new test file produces nothing on disk, and neither does asking for a header comment at the top of a script. The developer's dispatch function covers only half of the possible requests.

A handler for Claude's text editor tool (`text_editor_20250728` for Claude 4 and later models) has four command cases. `view` reads a file and returns its contents, `str_replace` replaces text in a file, `create` makes a new file, and `insert` adds text at a location. The Python skeleton is:

```python
def handle_editor_tool(tool_call):
    input_params = tool_call.input
    command = input_params.get("command", "")
    file_path = input_params.get("path", "")

    match command:
        case "view":
            pass
        case "str_replace":
            pass
        case "create":
            pass
        case "insert":
            pass
```

The aquarium project needs real code in the last two branches.